# Worked Example: Following `/format` from Command to Messages

The Claude Academy example of a document-management server on the Model Context Protocol (MCP) includes a prompt named `format`. A prompt is a pre-built, high-quality instruction template that the server's author provides so that clients do not have to write their own. This example traces one use of it with the document id `report.pdf`.

**The command.** The pattern is `/format doc_id`, and it reformats any document into markdown syntax. The user types:

```
/format report.pdf
```

**The request.** The client asks the server for the `format` prompt. An MCP prompt defines user and assistant messages, and the server replies with a list of them. This prompt returns a single user message.

**The message.** With the id filled in, the main instructions read:

```
Your goal is to reformat a document to be written with markdown syntax.

The id of the document you need to reformat is:

report.pdf

Add in headers, bullet points, tables, etc as necessary. Feel free to add in structure.
Use the 'edit_document' tool to edit the document.
```

A short command has expanded into four pieces of guidance: the goal, the target document, the kinds of structure to add, and the tool to use. The last line shows that prompt text can direct Claude to a particular tool, here `edit_document`.

**The delivery.** The returned list is ready to be sent straight to Claude.

**The preview.** Before users run the command, the author can see this same message in the MCP Inspector, which shows exactly what Claude will be sent and where `report.pdf` lands in the text.